The Core Structure template in the plugin-dev toolkit's `system-prompt-design.md` (Anthropic's `claude-plugins-official` repository) shows how each part of an agent system prompt is filled in. Responsibilities are numbered, with the main task first and supporting tasks after it. The process is a numbered list of concrete steps. Quality standards carry specifics, and every edge case comes with its own handling approach. These lines from the template illustrate each form:

```markdown
1. [Primary responsibility - the main task]
2. [Secondary responsibility - supporting task]

1. [First concrete step]
2. [Second concrete step]

- [Standard 1 with specifics]

- [Edge case 1]: [Specific handling approach]
```